Copying the data folders is how an administrator moves a Claude Desktop on third-party (3P) user to a new device when an export is blocked or incomplete. That covers four cases: policies don't let users save conversations and files to a zip file; Claude Desktop doesn't open on the old device, so no export can start; `allowedOrganizationUuids` is set under `claudeAiImport`, which turns off import from a file; or the user has more than 20 GB of data or 5,000,000 files, in which case an export leaves out some files or stops.